**Default workspace of a Linked billing app**

The default workspace is an app setting in Linked billing, the Claude Platform OAuth beta feature through which customers pay for a product's Claude usage from their own Claude organization. Claude API requests sent with a customer's own access token run in this workspace. Archiving it revokes its customers' OAuth tokens. For that reason, a move to another workspace treats archiving as step 6 of 6, done after every other step and only when the earlier workspace is no longer needed.